**Q: We have user, project and local Claude Code settings and I've lost track of which one sets our cleanup period. Can my TypeScript code tell me without starting a session?**

Yes. The TypeScript Agent SDK's alpha function `resolveSettings()` merges settings with the same engine as the CLI, without spawning it. Read the value from `effective` and its origin from `provenance`:

```typescript
import { resolveSettings } from "@anthropic-ai/claude-agent-sdk";

const { effective, provenance } = await resolveSettings({
  cwd: "/path/to/project",
  settingSources: ["user", "project", "local"],
});

console.log(`Cleanup period: ${effective.cleanupPeriodDays} days`);
console.log(`Set by: ${provenance.cleanupPeriodDays?.source}`);
```

If both lines print `undefined`, nothing is broken. That is the expected output on a machine where no settings file sets `cleanupPeriodDays`. The same pattern works for other top-level keys, since `provenance` records the supplying source for each top-level key in `effective`. As an alpha function, its API may still change.